Uploading an object, aborting a multipart upload and listing a multipart upload's parts are the S3 operations Anthropic can perform when it stores retained data in an Enterprise Frontier Safeguards (EFS) customer-held Amazon S3 bucket through the ingest role. The matching actions, `s3:PutObject`, `s3:AbortMultipartUpload` and `s3:ListMultipartUploadParts`, reach `slab/` and `media/` plus their counterparts `safeguards-data/slab/` and `safeguards-data/media/`. Fetching objects, listing the bucket and touching `slab-manifest/` all lie outside the role's rights. The CloudFormation statement behind these permissions is `WriteSlabAndMedia`.